Argument order is not uniform across the workspace member calls in the Python SDK for the Claude Admin API. A `wrkspc_...` ID leads the call when adding or listing members, which is done with `add` and `list`. A `user_...` ID leads when promoting or removing someone, and the workspace moves to the `workspace_id` keyword; those calls are `update` and `remove`.

```python
client = anthropic.Anthropic()
workspace = "wrkspc_01JwQvzr7rXLA5AGx3HKfFUJ"
user = "user_01WxYzAbCdEfGhJkMnPqRsTu"
members = client.organization.workspaces.members

members.add(workspace, user_id=user, workspace_role="workspace_developer")
members.list(workspace, limit=10)
members.update(user, workspace_id=workspace, workspace_role="workspace_admin")
members.remove(user, workspace_id=workspace)
```